**Q: I'm job hunting, so I'm curious about my side of things. What does Braintrust's Claude-powered platform do for candidates?**

According to Anthropic's case study, the Braintrust recruiting platform gives job seekers two things: personalized job recommendations and insights into their standing as candidates. That transparency lets job seekers identify skill gaps, and it lets them connect with mentors to improve their qualifications. The case study presents these as career growth opportunities, matching Braintrust's use of Claude both to speed up hiring for clients and to help job seekers advance their careers.